An owner who is told a report now recurs will reasonably quit making it manually, so a confirmation with nothing behind it does damage that takes time to show: no report comes, and eventually the owner decides the plugin doesn't work. To prevent this, a schedule may be described as set only when something has really been scheduled. That rule and the failure behind it appear in `shared/chain-seams.md`, part of Anthropic's Small Business plugin.